**Setup refused our certificate authority. Should I always get that CA revoked on the Claude Enterprise MCP tunnel afterwards?**

Not always. When setup fails with `the CA that you supply is not usable`, start by reading the rest of the message, which names the requirement you have to meet.

Revocation comes in only when two conditions hold: meeting the requirement takes a new CA, and no install uses the CA that setup refused. In that case, have an Owner (Owner or Primary Owner) revoke the refused CA before you add the new one, because a tunnel holds two CAs at most.

The "no install uses it" condition matters. Requests fail immediately on any install that still uses a revoked CA, until an Owner adds it again or you replace it.